MagicSchool, a K-12 AI copilot that uses Claude, helps teachers build responsible AI experiences for their students. Anthropic's case study explains that students do not use the AI to do their thinking for them. They turn to MagicSchool for early feedback on assignments, or to generate images and thought partnership that add depth to their work. All of this happens under the guidance of their teachers.